A marketing analyst on a Claude Team plan started moving all his lookups of company information into the "Ask Your Org" project. His reasoning was that a project set up for the whole organization, which he hadn't created himself, probably ran on a separate allowance and would spare his own usage.

That is not how it works. "Ask Your Org" is enterprise search, the pre-configured project on Team and Enterprise plans that searches connected tools such as Slack and Microsoft 365. Search queries made inside it count toward the plan's standard usage limits, in the same way as other projects and conversations. Using the project still makes sense when he wants cited answers drawn from company tools, but he should expect each of those searches to draw on his normal limits.